Every maintenance ticket at a wind farm has to be logged through one function, so the operations developer configured his Claude API requests to require that tool call instead of leaving the choice to the model. After he switched the model ID to `claude-sonnet-5-6`, those requests came back with a 400 error.

The setting he relies on is called forced tool use, and it is one of the request settings that can make a Claude Sonnet 5.6 request fail with a 400. Tools themselves are not the problem, since agentic tool use is among the typical uses of Claude Sonnet 5.6. Forcing the call is the part to examine.

He should check his request against the "Request requirements" section of the Claude Sonnet 5.6 migration guide, at https://platform.claude.com/docs/en/models/sonnet-5-6/migration-guide#request-requirements, which covers forced tool use along with prefill and sampling parameters.